**Adding a Claude Code column to a monthly per-person spend sheet**

An administrator wants Claude Code cost next to each person's name. In a Claude Console organization, one place to get it is the Claude Code Analytics API, whose per-user data covers activity and estimated cost. The other route is the cost endpoint of the Usage and Cost Analytics API, which is in beta and serves both Claude Console and Claude Enterprise organizations. The request keeps only Claude Code and splits the result by identity with `products[]=claude_code&group_by[]=actor`.